**Removing `ANTHROPIC_API_KEY` permanently**

An `ANTHROPIC_API_KEY` from a disabled organization has to be removed where it is defined if Claude Code is to stop using it for good. Delete lines of this form from `~/.zshrc`, `~/.bashrc` or `~/.profile`:

```bash
export ANTHROPIC_API_KEY=...
```

On Windows, check the PowerShell profile at `$PROFILE` and your User environment variables. If the same message appears again after you unset the variable, also remove it from any `.env` file you load and from the `env` block in your Claude Code settings files.